A market monitoring tool logs token use per customer, and its numbers look suspiciously low for questions that involved searching the internet. The logger records the input count from the first event of each stream and never updates it.

In a streamed Claude Messages API response with the web search tool, `input_tokens` appears twice: in the opening `message_start` event and again in the `message_delta` event near the end. The later figure can be far larger. Anthropic's example on Claude Opus 5.6, a question about New York City weather with one search, shows 2,679 input tokens in `message_start` and 10,682 in `message_delta`.

A logger that keeps only the opening value would record 2,679 for that request and miss the final count. The tool should read `usage.input_tokens` from `message_delta`. In `message_start`, the early figure sits under `message.usage`.